To leave feedback on a passage in Claude Docs without a mouse, select the text and press Ctrl+Alt+M on Windows or Cmd+Option+M on Mac, which comments on the selection. Reading an existing comment at the cursor's position uses that same combination, which opens it. When the comment is no longer needed on screen, pressing Escape closes it.